The refusal category makes no difference to one charge in Resumable Messages, the beta Claude API feature for continuing a paused turn. If a resuming request is refused after the API has begun to replay the incomplete block (the block left unfinished at the pause), the customer pays for that request's input and for any new output. The rates are those for a refusal partway through the response.